A batch pipeline that needs very long generations has nine Claude models to choose from for output of up to 300k tokens. One is a Haiku (Claude Haiku 5.5) and three are Sonnets (Claude Sonnet 5.5, Sonnet 5 and Sonnet 4.6). The rest are Opus models: Claude Opus 5.5, Opus 5, Opus 4.8, Opus 4.7 and Opus 4.6. Each reaches that beta limit on the Message Batches API through the `output-300k-2026-03-24` beta header.